**How to start using the Postiz plugin in Claude Code**

Postiz, made by Nevo David and listed in the claude.com plugin marketplace, is a social media automation plugin for Claude Code. It lets a user schedule posts, manage integrations, upload media and track analytics on 28+ platforms without leaving Claude Code. Every prompt below is one that the marketplace listing suggests.

**1. Set the key.** Before prompting, set the `POSTIZ_API_KEY` environment variable. After that, requests are written in natural language.

**2. See which accounts are connected.** An integration is a connected social media account, and this prompt lists them:

```
List all my connected social media integrations
```

**3. Look up settings that belong to one platform.** Postiz offers platform-specific settings discovery, which finds options such as Reddit flairs or YouTube playlists. For Reddit, ask:

```
What Reddit flairs are available for my connected subreddit?
```

**4. Add media.** The plugin uploads images, videos, audio and documents. One prompt can cover both the upload and the post:

```
Upload this image and create a post with it on Instagram
```

**5. Schedule a post.** Name the platforms, the time and the subject:

```
Schedule a post to LinkedIn and X for tomorrow at 9am announcing our new feature
```

**6. Check the results.** Postiz tracks engagement at two levels, for a platform as a whole and for an individual post. To see recent figures, ask:

```
Show me analytics for my recent posts
```